Several minutes of silence is what a client should expect on a Claude API stream when a tool call includes a 20K-token parameter under default settings. Nothing is sent during that time because the API waits for the whole parameter, validates it, and only then releases the `input_json_delta` events that carry the tool's input. This hold-and-validate behavior applies to each tool-input parameter, and it is what a user-defined tool gets when its definition leaves out `eager_input_streaming`.